Gabriela limits which model providers Claude Code may use on her team's computers, and she is now moving the team to a company gateway configured centrally.

Her restriction is `allowedProviders` in the computers' managed settings. Kept beside the Enterprise Admin Console, that list must include the provider chosen on the console's **Connection** page. For a gateway, she adds `customEndpoint` to the list and sets `ANTHROPIC_BASE_URL` in the managed `env` to the console's **Gateway base URL**, written with a lower-case host and no trailing slash:

```json
{
  "allowedProviders": ["customEndpoint"],
  "env": {
    "ANTHROPIC_BASE_URL": "https://gateway.example.com"
  }
}
```

A cloud provider can need the same treatment. If its base URL in the console isn't the provider's own service address, the list takes `customEndpoint` in addition to the provider, and the managed `env` holds that exact address, for example as `ANTHROPIC_BEDROCK_BASE_URL`.